**Q: I've been reading about Vybit's public notification endpoints, the public "vybits," and I'm curious which tools Claude gets for finding them and subscribing. What does the Vybit Notifications plugin offer there?**

The Vybit Notifications plugin, listed in the Claude marketplace, has seven tools in this area. Two concern public vybits:

```
vybits_browse_public
vybit_get_public
```

Five concern subscriptions:

```
subscription_create
subscriptions_list
subscription_get
subscription_update
subscription_delete
```

Watch the plurals when you write these names. `vybits_browse_public` and `subscriptions_list` start with a plural noun, while the other five start with a singular one. The listing describes the matching capability as being able to "browse and subscribe to public vybits".